Narrowing a search that spans chat, email, documents and other company tools has to account for each tool's own native query syntax. A user writes a filter in the query, and it is applied across those syntaxes. The supported set is `from:`, `in:`, `after:`, `before:` and `type:`. These filters belong to the search command, `/enterprise-search:search`, of the Enterprise Search plugin in Anthropic's knowledge-work-plugins repository.